`caller` is a field on a client `tool_use` block that, under programmatic tool calling on the Claude API, names the `code_execution` block responsible for the call. Such a call comes from code running inside the `code_execution` tool and not directly from Claude. The code has already started and is paused. Sending `tool_result` blocks, together with the `id` from the response's `container` field, resumes that execution; it does not start a deferred tool.